**Q: When someone types a plugin's skill with arguments in Claude Code, do I have to split the line myself in my hook, or does it arrive already parsed?**

A `UserPromptExpansion` hook, which runs when a user-typed command expands into a prompt, gets the name and arguments as separate fields plus the full line. Typing `/my-plugin:example-skill arg1 arg2` yields these values next to the common input fields:

```json
{
  "expansion_type": "slash_command",
  "command_name": "my-plugin:example-skill",
  "command_args": "arg1 arg2",
  "command_source": "plugin",
  "prompt": "/my-plugin:example-skill arg1 arg2"
}
```

Here `command_name` keeps the plugin prefix without the leading slash, `command_args` is a single string holding both arguments, `command_source` reports `plugin`, and `prompt` holds the whole line.